**Replacing a federation issuer's whole JWKS configuration**

The signing-key (JWKS) configuration of a federation issuer, an external OIDC identity provider registered with a Claude API organization, is swapped out as a single unit. A request that changes it should therefore describe the full configuration wanted, in the form of a `BetaJWKSInline`, `BetaJWKSExplicitURL` or `BetaJWKSDiscovery` value. The new shape is not merged field by field into the old one, even though the operation as a whole is a partial update. The body parameter with this behavior is `jwks`, on the beta Update Federation Issuer endpoint.